In the Anthropic Terraform provider (public beta), an `anthropic_external_key` resource represents an organization-scoped CMEK external key config that workspaces attach to. Its provider fields, which identify the KMS provider and how to authenticate to it, become effectively immutable once any workspace references the config. The reason is decryption: data that has already been encrypted needs the config in order to be decrypted.